A customer tells Yusuf that the footer of his desktop app's settings dialog gets cut off. On Yusuf's wide window everything looks fine, and he has spent ten minutes dragging the corner around, hunting for the size that breaks it.

Visual bugs that appear only at certain window sizes suit computer use, the Claude Code CLI feature that lets Claude see and operate apps on macOS 14 or later (Pro, Max and Ultra plans; public beta on Team and Enterprise). Once he has enabled `computer-use` in `/mcp`, Yusuf can write:

```text
The settings modal clips its footer on narrow windows. Resize the app
window down until you can reproduce it, screenshot the clipped state,
then check the CSS for the modal container.
```

Claude resizes the window, captures the broken state in a screenshot, and reads the relevant stylesheets.